**Why a legal skill may produce generic output**

Generic output from a Claude for Legal skill most often traces back to skipped setup, according to the project's README. The skills in a plugin all depend on a practice profile, written in plain English, that records house style, escalation rules and the team's playbook. That profile sits at `~/.claude/plugins/config/claude-for-legal/<plugin>/CLAUDE.md`. It is produced by the plugin's cold-start interview, invoked with `/<plugin>:cold-start-interview` (for example `/privacy-legal:cold-start-interview`), which is why the README says that interview should come before anything else.